**Stripe Payouts in the month-end-prep skill**

Stripe calls its settlements Payouts. According to the settlements reference in the month-end-prep skill of Anthropic's Small Business plugin, the Stripe connector returns payout objects plus the balance transactions within each payout. The key fields are:

- `id`: the payout ID
- `arrival_date`: a Unix timestamp of the bank arrival date
- `amount`: the net payout in cents, with fees already deducted
- `status`: only `paid` is used for reconciliation